`/claim-chart`, a skill in Anthropic's claude-for-legal repository, tells Claude to chart each asserted dependent patent claim by referencing its parent claim and charting only the additional limitations. Claude must produce the actual rows for each dependent in Step 4 of the patent workflow and must not emit a note that dependents "should be charted." The skill also has Claude flag Markush groups, Jepson claims, product-by-process claims and method-step order dependencies, each with a note on its unusual construction rules.